Ibrahim builds an agent for a warehouse terminal where the search box must be clicked before any text entry. He made his typing handler issue that click through the same entry point his outer loop uses, and now the agent hangs without an error.

His driver extends `BetaAbstractComputerToolset20260801`, the beta computer toolset base class in the Anthropic TypeScript SDK. Calling `run` or `toolResult` from inside a tool makes the call wait on itself, which explains the hang. When one tool needs another, it calls that tool's method directly:

```ts
protected override async type_(ctx: BetaToolsetCallContext, input: BetaComputerTypeInput) {
  await this.left_click(ctx, { coordinate: [640, 360] });
  await this.backend.type(input.text);
}
```

Here `type_` is the method for the `type` tool, `left_click` is his own override, and `this.backend` is his connection to the desktop. `toolResult` stays outside the tools, where it answers the model's `tool_use` blocks.